After a user is added to a Workspace with `POST /v1/organizations/workspaces/{workspace_id}/members`, the Claude API replies with a record of the membership. Code reading that reply finds the user in `user_id`, the Workspace in `workspace_id` and the role in `workspace_role`, plus a `type` field whose value never varies from `"workspace_member"`. This four-field response of the beta Create Workspace Member endpoint is called a `BetaWorkspaceMember` object.